A web page that a product passes to Claude may hold instructions the builder never wrote, and the same is true of files and transcripts. For an offering that aims to be non-promptable, with restrictions enforced by the product, such content needs a defense even when end customers can't edit the system prompt. The recommended step is to follow Anthropic's guidance on indirect prompt injection.